**Q: For aggregated law firm alerts in reg-feed-watcher, my understanding is that JD Supra is open but noisier, while Lexology needs a login. Correct?**

Yes, that matches how the reg-feed-watcher source catalog in Anthropic's claude-for-legal regulatory-legal plugin describes them. Lexology, owned by LBR, requires a free account and lets you build RSS feeds by topic and jurisdiction at `https://www.lexology.com/account/rss`; the catalog calls that capability powerful. JD Supra needs no authentication and offers multiple topic feeds at `https://www.jdsupra.com/legal-news/rss-law-feeds.aspx`, but the catalog describes it as "Broader and noisier than Lexology." Both aggregate firm alerts, so both are secondary sources whose items should be traced to the regulator. These URLs were verified as of May 2026 and may change.